A penetration-testing team at a cloud backup company takes part in Anthropic's Cyber Verification Program, and another department joined a different access program last year. Now a coding assistant vendor has sent a link to apply, and a developer wonders whether all of these arrangements can coexist.

The Cyber Verification Program can be combined with Enterprise Frontier Safeguards (EFS, in beta). The other benefit of applying from a vendor's link behaves differently. The data retention exemption, which lets the models that require data retention run under the vendor's Legacy zero data retention, doesn't cover Cyber Verification Program requests.

The second program is an open question, since EFS can't be combined with some Anthropic access programs. The developer should list which programs the company's organizations use and give that list to the Anthropic account team or to Anthropic support.